Looking for a place to put a GitHub or Asana token on a Claude Managed Agents agent turns up nothing, and that is deliberate. Agent definitions get reused, so they hold no secrets. OAuth credentials go into a vault, while the agent only declares which servers it connects to. Those are MCP (Model Context Protocol) servers, which offer third-party capabilities in a standardized form, and the agent-side declaration is the `mcp_servers` array.